**I want to sort Claude Opus 4.8's code-review findings programmatically and discard weak ones myself. What should the prompt ask the model to attach to each one?**

Ask for two things on every finding: a confidence level and an estimated severity. The recommended coverage prompt for Claude Opus 4.8 does this, and it also tells the model which kind of mistake to prefer:

```text
Your goal here is coverage: it is better to surface a finding that later gets filtered out than to silently drop a real bug. For each finding, include your confidence level and an estimated severity so a downstream filter can rank them.
```

In the full prompt, these sentences follow an instruction to report every issue, including uncertain and low-severity ones. Your sorting code then serves as the downstream filter.